# Planning brief: does your Security posture integration need the daily check?

Teams that pull Security posture data from the Claude Compliance API have two sources. The Activity Feed delivers attestation activities, which a security information and event management (SIEM) system stores. The Security posture endpoint returns each organization's current results.

**Who needs the check.** The feed can deliver an activity late, and the endpoint holds no history, so either one can show a change that is missing from the other. A team that stores activities should compare the two once a day to find what its SIEM lacks. A team that only reports current results can skip the check.

**What it cannot fix.** Some mismatches are not ingestion faults, because the feed does not record every change. An attestation may predate the first activity the feed has for its security control, and in rare cases a change produces no activity at all.

**Access to arrange.** The job needs a Compliance Access Key that covers the organization. Two scope choices work:

- `read:compliance_org_data` for the endpoint together with `read:compliance_activities` for the Activity Feed
- `read:org_audit`, which serves both

**Scheduling.** Place the job after the day's daily re-read of the Activity Feed finishes, so that late activities are already stored.

**Work to estimate.** A run collects each linked organization's `uuid` from List organizations and makes one endpoint call per organization. It then sets aside anything that cannot be compared, groups the remaining stored attestation activities by control, and keeps the newest by `created_at`, which leaves one activity or none per control. Each remaining control receives one of three verdicts: Match, Expected, or Look into.